**Refusal came back and no second model ran. What did I miss?**

*We turned on `server-side-fallback-2026-07-01` for all traffic, which I thought enabled retries everywhere.*

The beta by itself changes nothing. Server-side fallback needs two things: the request must include the `fallbacks` field, and the trigger must be a refusal from a safety classifier. Check the request body first for something like this:

```json
{ "fallbacks": "default" }
```

A request that didn't fall back is a known troubleshooting case. If both conditions hold, look at the exceptions. The refusal's category may be excluded, `"default"` routing may have silently dropped a model you can't access, or a structured-output schema may be unenforceable on the fallback model. The feature is in beta on the Claude API and Claude Models on Google Cloud (Anthropic managed).